Both `ANTHROPIC_API_KEY` and `ANTHROPIC_AUTH_TOKEN` should be unset if an Anthropic SDK appears to skip Workload Identity Federation. The symptom looks like success: Claude answers the request, yet the Authentication events tab in the Claude Console has no token exchange for the workload. That combination means the SDK authenticated with some other credential. Remove the two environment variables from the workload, such as one set up with Idira Secure Workload Access, and repeat the call.